The Juniper Square plugin for Claude includes one connector and six skills. The connector is named Junipersquare, and it connects to mcp.junipersquare.com. The six skills are capital-call-follow-up, contact-import, data-room-builder, document-coverage-audit, entity-org-chart and investor-tearsheet. All seven items appear under "What's included" on the plugin's Claude marketplace listing.